A GitHub App on a ruleset's bypass list lets an `ant apply` workflow push its lockfile when GitHub rules block direct pushes to the default branch. Without the bypass, the commit of `claude-lock.json` (the file recording which Claude API resources were created) can't get through. The fix has two parts: add the app to the ruleset's bypass list, then set `token` in the workflow's `actions/checkout` step to that app's installation token.